**`cma-server-admin bootstrap`**

`cma-server-admin` is the admin CLI for a self-hosted Claude Managed Agents server, and its `bootstrap` command creates an environment and an environment key for workers that you run yourself. Use it for this job, not the Claude Console. The CLI sits at the top of the release archive, so run the command from there. In this example, `ANTHROPIC_API_KEY` holds the server API key:

```bash
echo "$ANTHROPIC_API_KEY" | ./cma-server-admin bootstrap \
  -base-url http://127.0.0.1:8400 -name my-env -key-file -
```